**Why Attribution Data Misleads: Pitfalls Named in the Marketing Plugin's performance-report Skill**

Attribution is the practice of deciding which marketing touchpoints get credit for a conversion. The performance-report skill, part of Anthropic's Marketing plugin in the GitHub repository anthropics/knowledge-work-plugins, lists several ways in which this credit can be misread.

The first pitfall concerns single-touch models, which give all credit to one interaction. A last-touch model credits the final interaction before conversion, and a first-touch model credits the opening one. Each model is biased in a predictable direction. The skill says that awareness channels such as display, social and PR will always look bad under last touch, and that conversion channels such as search and retargeting will always look bad under first touch. For this reason it warns against optimizing one channel in isolation on single-touch figures.

A second pitfall is self-reported attribution, in which customers are asked "how did you hear about us?" The skill regards the answers as useful qualitative color, but it calls them unreliable as quantitative data.

The third pitfall applies whichever model is chosen. Tracking has gaps across devices and across channels, so the skill holds that attribution data is always incomplete.

These cautions bear on the longer review cycles that the skill recommends. Each month it calls for a full performance review that identifies new optimization opportunities and updates forecasts. Each quarter it calls for a strategic review of channel mix, budget allocation and targeting strategy. A team that weighs display against search in that quarterly review is comparing two channels that a single-touch model treats unequally.